**Microsoft admin-consent redirect in Claude for M365**

The Microsoft Graph consent link for the Claude for M365 Office add-ins uses Microsoft's admin-consent endpoint. After the admin responds, Microsoft redirects the browser to `pivot.claude.ai/auth/callback`. By Microsoft's specification, that redirect reports only the outcome of the consent: a boolean named `admin_consent` and the `tenant` ID. It never includes an access token or an authorization code. The callback page displays a confirmation message and nothing else.